Anthropic's failed-check email for customer-owned storage in Enterprise Frontier Safeguards (beta) has different recipients on different platforms. In general, it usually goes to the organization's members who can manage encryption keys. Two platforms are exceptions: on Claude Platform on AWS and on Claude Models on Google Cloud (Anthropic managed), it usually goes to the person who completed the organization's setup. Anthropic usually sends the message even when the failing bucket is **Draining**, meaning previously used by a workspace and now unused.